# Troubleshooting guide: the Telegram plugin for Claude Code

The `telegram@claude-plugins-official` plugin uses an MCP server that logs into Telegram as a bot and relays messages to a Claude Code session. Find the symptom below and check the matching rule.

**The bot doesn't answer a direct message.** Confirm that the session was started with `--channels`, because the server won't connect otherwise. Exit and relaunch:

```sh
claude --channels plugin:telegram@claude-plugins-official
```

**Bun is missing.** The server runs on Bun, so install this prerequisite:

```sh
curl -fsSL https://bun.sh/install | bash
```

**A different token seems to be in use.** `/telegram:configure` followed by the bot token stores `TELEGRAM_BOT_TOKEN=...` in `~/.claude/channels/telegram/.env`, a file you may also write by hand. If the variable is set in your shell environment as well, the shell value wins.

**An emoji isn't accepted.** The `react` tool, which reacts to a message by ID, and the `ackReaction` setting both take only Telegram's fixed emoji whitelist, which includes 👍 👎 ❤ 🔥 👀.

**A message can't be edited.** `edit_message` works only on messages the bot sent previously. It is useful for turning a "working…" update into the result. The typing indicator is triggered automatically by inbound messages.

**A photo arrives compressed.** Telegram compresses photos. The plugin saves inbound photos to `~/.claude/channels/telegram/inbox/` and puts the local path in the `<channel>` notification so the assistant can `Read` it. When the original file matters, long-press it and choose Send as File to send it as a document.

**You need a user ID or finer access rules.** Access control uses numeric Telegram user IDs, and @userinfobot gives you yours. The plugin's ACCESS.md covers DM policies, groups, mention detection, delivery config, skill commands and the `access.json` schema.